**I've got two IDs in my notes from our encryption key setup on Claude Platform, one starting `ekey_` and one starting `wrkspc_`. Which goes where?**

The `ekey_<id>` value identifies your customer-managed encryption key (CMEK) registration. It's the `id` field of the Admin API's create response, an object with `"type": "external_key"`. The value that begins with `wrkspc_` is a workspace ID.

Validation takes only the `ekey_` ID. Attaching takes both: the workspace ID first, then the `ekey_` ID as `external_key_id`. In Python:

```python
import anthropic

client = anthropic.Anthropic()

validation = client.organization.external_keys.validate("ekey_<id>")

workspace = client.organization.workspaces.update(
    "<workspace-id>", external_key_id="ekey_<id>"
)
```

Replace `<workspace-id>` with the `wrkspc_` value. Confirm both IDs before you run the update, because attaching a key is permanent.